Early events go missing when a script posts its opening message to a Claude Managed Agents session (beta) and subscribes to events second. In Anthropic's `ant` command-line tool, the event stream carries nothing that was emitted before it opened. The fix is to reverse the order: run `ant beta:sessions:events stream --session-id "$SID"`, keep it open, and then call `ant beta:sessions:events send` with the kickoff. This ordering is known as the stream-before-send pattern.